"Your rollout" is the seventh and final part of the Claude Academy course "Deploying Claude Enterprise with confidence". It follows the Visibility part and has two lessons: "How the decisions connect" and then "When a new product arrives". The second of these is the lesson that comes directly before the course quiz.